**Code review: a formatter that treats every setting as a switch**

This plain Python function was submitted to summarize the `updates` array of a `ClaudeOrganizationSettingsUpdated` activity, which the Claude Compliance API returns from `GET /v1/compliance/activities` when organization settings change.

```python
def summarize(update):
    state = "on" if update["current_value"] else "off"
    return f'{update["type"]}: {state}'
```

**Missing fields.** `current_value` and `previous_value` are optional and nullable, so indexing can raise a `KeyError`, and a null is printed as "off".

**Strings.** `claude_code_team_memory_mode`, the Claude Code team memory mode, takes `"all_org_members"`, `"github_repo"`, `"off"`, `"specific_groups"`, `"unspecified"` or null. The string `"off"` is truthy in Python, so the function would print "on". The code execution domain allowlist template, `code_execution_domain_allowlist_template_changed`, is also a string: `"custom"`, `"full_egress"`, `"package_managers"`, `"unspecified"` or null.

**Arrays.** `code_execution_domain_allowlist_changed` reports the code execution domain allowlist as an array of strings or null. Reducing it to a switch discards the contents. Its neighbor `code_execution_network_egress_enabled`, the code execution network access setting, really is boolean.

**Maps.** `browser_extension_settings` reports the browser extension setting as a map or null, whereas `is_desktop_extension_allowlist_enabled` reports the desktop extension allowlist setting as a boolean or null.

The revision uses on and off only for real booleans, and it shows the earlier value as well:

```python
def show(value):
    if value is None:
        return "null"
    if isinstance(value, bool):
        return "on" if value else "off"
    return repr(value)

def summarize(update):
    before = show(update.get("previous_value"))
    after = show(update.get("current_value"))
    return f'{update.get("type")}: {before} -> {after}'
```